**Q: After a server-side tool loop on Claude's beta Messages API, I plan to work out the context window size from the last `message` entry in the per-iteration usage. Is that the intended approach?**

Yes. In `BetaIterationsUsage`, the array reported in `usage.iterations`, `message` entries represent model sampling iterations, such as the turns of a server-side tool use loop. They serve two purposes: calculating the context window size from the last `message` entry, and understanding how tokens accumulate across server-side tool use loops. Filter by `type` instead of taking the final array element, because that element can be a `compaction` entry, from which the context window size should not be derived.

```python
iterations = response["usage"]["iterations"]
messages = [e for e in iterations if e["type"] == "message"]
last_message = messages[-1]
```